**Decision guide: which control to use in Claude Code 2.1.300**

Four features in the Claude Code 2.1.300 changelog come with a control, and they differ in whether action is needed to start them or to stop them.

**If you use Claude Platform on AWS and want an advisor,** pick one. The release added `/advisor` on that platform, and there are three ways to choose: the `/advisor` command, `advisorModel`, or `--advisor`. Until one of them is used, no advisor runs. If you want the advisor turned off, set `CLAUDE_CODE_DISABLE_ADVISOR_TOOL=1`.

**If you do not want large requests compressed,** opt out explicitly. Large requests to api.anthropic.com use gzip compression even with telemetry disabled, so switching telemetry off does not avoid it. Setting `CLAUDE_CODE_GZIP_REQUEST_BODIES=0` does.

**If text highlighted in VS Code keeps joining your messages,** use the new `claudeCode.attachSelection` setting. It exists to stop text selected in the editor from being added to what you send.

**If you want Claude in Slack to answer in a channel shared with another organization,** ask an Owner or a Claude Tag admin. Claude Tag's support for these Slack Connect channels is off by default, and those roles can allow it. When an existing channel becomes a Slack Connect channel, the access bundles an admin attached to it continue to apply, so removing and re-attaching them is unnecessary.

The advisor and Slack Connect answers wait for someone to enable them, while gzip compression of large requests applies until it is turned off.